**Q: If I become a Maintainer of an MCP SDK, do I need Core Maintainer sign-off on every decision?**

No. In the Model Context Protocol project, Maintainers steward a specific area, such as an SDK, the documentation or a Working Group, and they make the decisions for that area independently. You escalate to the Core Maintainers, who steer the specification and overall direction, when that is needed, not as a routine step.

Maintainers get write access to their respective repositories, meaning the ones for their own area. The independence has limits from above: Core Maintainers can veto a Maintainer decision by majority vote, and Lead Maintainers can veto any decision by Maintainers or Core Maintainers.